Once Claude Code sends network traffic through a proxy named in `HTTP_PROXY` or `HTTPS_PROXY`, some hosts may need to be reached without it. Claude Code supports a bypass list for that case: each domain or IP on the list receives its requests directly rather than through the proxy server. The list is the value of the `NO_PROXY` environment variable.